# Decision guide: is a Zoom Marketplace app ready for review?

These questions draw on the Marketplace Publishing & ISV Guide, which belongs to the partner-built Zoom plugin in Anthropic's knowledge-work-plugins GitHub repository. The guide puts the review period for a submission at typically 2-4 weeks. A "no" to any question below marks something to fix first.

**Does the app request only the OAuth scopes it needs?** Scopes are the permissions an app asks for, and the guide wants them minimal. It treats `meeting:read`, `meeting:write` and `user:read` as good, specific choices, and `account:read:admin` and `account:write:admin` as overly broad.

**Can a user tell what each scope allows?** Every scope should carry a clear description in the Marketplace. The guide's samples:

| Scope | Description shown to users |
|---|---|
| `meeting:read` | View your meetings |
| `meeting:write` | Create and update meetings on your behalf |
| `recording:read` | Access your meeting recordings |

**Is `app_deauthorized` handled?** This webhook event signals that a customer uninstalled the app. Handling it is a must in the guide, and its absence commonly leads to rejection.

**Does the privacy policy cover Zoom data usage?** If it does not, the app has one of the privacy policy issues that the guide lists among common rejection reasons.

**Does every advertised feature work?** The guide requires all of them to function, and non-functional features are another frequent cause of rejection.